**Import paths `anthropic-sdk-go/v2` and `anthropic-sdk-go/v2/toolrunner`**

`github.com/anthropics/anthropic-sdk-go/v2` provides the client in Anthropic's documented Go program for the tool runner, and `github.com/anthropics/anthropic-sdk-go/v2/toolrunner` provides the helpers for defining tools. The tool runner is a beta feature of the Claude Go SDK that runs tools when Claude calls them. After those imports, `main` opens by creating a client with `anthropic.NewClient()` and a context with `context.Background()`.

```go
import (
	"context"
	"fmt"
	"log"

	"github.com/anthropics/anthropic-sdk-go/v2"
	"github.com/anthropics/anthropic-sdk-go/v2/toolrunner"
)
```